**Asking Claude for an athlete's meal plan**

To get a day of meals for an athlete from Claude, a prompt could ask "What should this person eat?", but that question is weak because it names neither the output nor its limits. An instruction led by an action verb does the job better: "Generate a one-day meal plan for an athlete that meets their dietary restrictions." This before-and-after pair is the worked example of clear and direct prompting in Claude Academy's "Claude with Amazon Bedrock" course.